The `/analyze` skill of Anthropic's Data Analyst plugin also works without a data warehouse connection. In that case it tells Claude to ask the user for data in one of three ways: pasting query results directly, uploading a CSV or Excel file, or describing the schema so Claude can write queries for the user to run. For queries meant for manual execution, Claude uses the `sql-queries` skill for dialect-specific best practices. Analysis proceeds once the data is provided.